# Worked example: one project chat on a 24 GB laptop

Priya uses Claude Desktop on third-party (3P) 20.12914.0 on a laptop with 24 GB of memory, with project chats enabled. She asks the project chat, the conversation where Claude coordinates a project's work, to compare seven competing products.

**How many threads can work at once?** Claude starts a thread for each piece of work, and each thread is a task of the project. The base limit is five threads at work per project. Her version lets a project go over five until the threads at work in all projects reach one for each 3 GB of memory, and 24 / 3 gives eight. With no other project busy, seven threads fit. On a 16 GB device, which falls under 18 GB, the figure would be six. A version before 20.12914.0 would hold the project to five.

**Can the project chat look things up?** Yes. Since 20.10192.0, Claude can use Web Search and Web Fetch in the project chat under the settings that apply to a task. Before that version, only the threads could use them.

**What happens when a thread finishes?** Claude Desktop starts a turn in the project chat by itself, as it also does when a reminder that Priya set on a thread comes due. Her project chat is in the **Auto** permission mode, so the safety classifier decides whether Claude asks before starting another thread. Each thread still asks as its own mode says.

**Cleaning up.** Priya deletes a finished thread on the project's page. Since 20.3155.0, the app first copies the files that Claude made in the thread to the project's folder, where they stay. If it can't keep them, it tells her before deleting that the files go too.